Before porting code to Claude on Google's Agent Platform, search it for two kinds of dependency. The first concerns how content gets in: images or documents supplied by URL, or files supplied through the Files API, are input sources that this offering doesn't accept. The second concerns which endpoints the code calls, because the Admin API, Compliance API, Usage and Cost API, Models API, and Message Batches API aren't available. Both limits belong to Claude Models on Google Cloud (Google managed).